Sometimes a project owner declines to pay for a baseline run, and the Claude API cost per task has to be estimated by reading the code. That estimate still needs token figures for the prompts and files the code sends. Those figures can be obtained with no inference taking place: the Claude API's `count_tokens` returns the count alone. The resulting baseline is marked as an estimate, and a bill figure read off the Console can be used alongside it.